**The two parts of an MCP tool error message**

An error message from a tool on an MCP (Model Context Protocol) server should tell Claude two things every time: what went wrong and what to do next. Take a room booking server with a `book_room` tool, which books a room by its ID, and a `find_available_rooms` tool, which lists each available room's name and ID number. For a bad ID, "No room has the ID 612" states what went wrong. "Call find_available_rooms to look up the room's ID" states what to do next.